**Will the MCP Registry tell me which server is best?**

*Say several Model Context Protocol servers do roughly the same job. Does the official registry team pick a winner or rank them, so my client app can just take the top one?*

It doesn't. Ranking MCP server implementations, or choosing between them on behalf of MCP clients or end users, is explicitly out of scope for the MCP Registry Working Group. The group maintains an open catalog and API so that clients, sub-registries (catalogs that further distribute server metadata), and end users can discover, evaluate, and install publicly available servers. The selection itself is not made for you. If your client needs to prefer one implementation over another, don't expect the working group to supply that judgment.